The `has-error` class is the example that the Form Completion Assistant use case of the partner-built Zoom plugin (anthropics/knowledge-work-plugins) gives for a support agent who can't see validation errors during co-browsing. The suggested solution is to add visual indicators that aren't masked, meaning not hidden from the agent. The example adds the class to the field's parent element rather than to the field itself:

```javascript
field.parentElement.classList.add("has-error");
```